**Q: My ETL turns null spend values into zero for the skills report. Any reason not to?**

Yes, the two mean different things. In the Claude API's Get Skill Usage response (`GET /v1/organizations/analytics/skills`, Claude Enterprise plan, `read:analytics` scope), `estimated_overage_spend` and `attributed_list_price` are both null when spend reporting is not enabled for the organization. Both are also null on `office_agent` product cuts dated before 2026-06-18, when Office Agent attribution data starts. `attributed_list_price` is additionally null on `chat` product rows and on ungrouped rows with no attributable usage.

The string "0" is a real result. For `estimated_overage_spend` it means that no overage spend was attributed. For `attributed_list_price` it means that attributable usage existed but none was attributed to this skill.